**Questions and answers about Claude's "Install as app"**

*What is the feature, and when did it arrive?*
"Install as app" lets people use Claude artifacts, work outputs such as charts, webpages, or trackers made with Claude, to create, run, and share desktop apps. Anthropic announced it on November 24, 2026, when it started rolling out in beta in Claude for Mac and Windows.

*Where is the option for an artifact I already have?*
It is in the Share menu. Update Claude for Mac or Windows first, then open the artifact and choose "Install as app."

*Can any artifact become an app?*
No. Some artifacts can't be installed, and Claude Docs, Slides, and Sheets are among them.

*Will the app open without an internet connection?*
It won't. Opening an installed app requires being online.

*Do I have to be signed in?*
Yes. Along with being online, you must be signed in to Claude to open the app.

*What can a newly installed app do if I haven't granted it anything more?*
At the Default level, an installed app is limited to what it would be able to do in a browser.

*What other permission levels exist?*
There are three in total. Besides Default, the levels are App permissions, under which an app can ask for common features that Claude can tightly control, and Full computer access, under which it can ask to run programs and read, change, or delete files without asking each time. Anthropic doesn't review apps before installation and advises giving full access only to apps you trust.